Skiers text a resort bot to ask which lifts are open. After the team made Claude Sonnet 5.5 respond with no up-front reasoning, two bugs appeared in the logs. Sometimes the bot answered without checking the live lift-status tool. Other times it sent the skier what looked like a tool request typed out as ordinary words.

Both symptoms match a known quality cost of turning off thinking, here `thinking.type` set to `"between_tools"` on the Messages API at `high` effort or lower. With no thinking, Claude can skip a tool call that it needs, or it can write a tool call as plain text instead of making it.

Turning off thinking suits short, routine tasks and lowers quality on tasks with several steps. The better first step for speed is to leave thinking on and lower effort, which still lets Claude think about the rare hard request.